Version 0.2.0 of the google-cloud-sdk package in Anthropic's TypeScript SDK was released on 2026-10-20 with one Google Cloud feature entry covering two changes. The package started using the v1 endpoints, and it added the organization endpoint. It followed version 0.1.0 (2026-10-14) and came one day before version 1.0.0 (2026-10-21).